Claude Duet for Mac does not sell plans or usage credits inside the app. Both are bought on the web, and the app opens claude.ai for the user so that the purchase can be made there. The Mac app itself is available on Pro, Max, Ultra, and Team plans, and on Enterprise plans in the private beta.